**Anthropic Ruby SDK 2.0.0**

Version 2.0.0 of the Anthropic Ruby SDK (`anthropic-sdk-ruby`) was released on 2026-10-21. It added support for the new API version 2026-10-21, and that addition was marked as a breaking change, so a Ruby project upgrading from a 1.x release to 2.0.0 crosses a breaking boundary. The release also extended the method that lists spend limits in two ways: it gained a `workspace_id` filter, and it gained the `usage_tier` scope type.